# Changing the MCP specification in the final month

In the last month before a Model Context Protocol (MCP) specification release, a change needs approval from more than half of the Core Maintainers, given in a recorded vote, and must go through the critical fix procedure. Only two kinds of problem qualify: a critical security vulnerability, or a release-blocking defect in correctness or interoperability. Such changes are called critical fixes, and the milestone that imposes this restriction, 1 month before release, is the hard freeze.